**If I set `list: undefined` on a `ResourceTemplate`, clients can't read those resources anymore, correct?**

Incorrect. In v2 of the MCP TypeScript SDK, a `ResourceTemplate` describes resources by a URI pattern with variables, and `{ list: undefined }` leaves its instances readable but unlisted. They can still be read by URI and are simply absent from `resources/list`. This template for user profiles behaves that way:

```typescript
new ResourceTemplate("example://users/{userId}", { list: undefined })
```

To make the instances appear in `resources/list`, give the template a `list` callback that returns `{ resources: [...] }`.